To look back at every user turn, tool result and status update from an agent run, an application can retrieve the complete record from the service that keeps it. Files and conversation also carry over from one interaction to the next. In Claude Managed Agents (beta), the retrievable record is the event history, and the persistent filesystem and conversation history are what make a session stateful.